A consultant at a three-person firm spends her weeks on client reports, presentation decks and budget workbooks. Her colleague maintains the firm's small web app and keeps a list of defects to repair. They want one model whose strengths match this mix.

According to Anthropic, Claude Sonnet 5.5 is strongest in three areas: well-scoped everyday tasks, fixing bugs, and polished documents, slides, and spreadsheets. Her reports, decks and workbooks fall in the third area, and her colleague's defect list falls in the second.

The qualifier in the first area matters. Anthropic's claim covers everyday tasks that are well-scoped, meaning jobs with clear boundaries. The pair can reach Claude Sonnet 5.5, the faster, lower-cost complement to Claude Opus 5.5, through the Messages API with the model ID `claude-sonnet-5-5`.